**Questions and answers: adopting token counting on Claude Platform**

*Is token counting a beta feature?*
No. Token counting, which reports the tokens in a message before Claude receives it, has stable status.

*Which models can I count against?*
Every active model supports it on the Claude API.

*Where else does it run?*
It is stable on Amazon Bedrock, on Claude Platform on AWS, on Microsoft Foundry, and on Claude Models on Google Cloud in both the Anthropic managed and the Google managed offerings. On Amazon Bedrock (bedrock-runtime) it is stable as well, and there it goes through Amazon Bedrock's `CountTokens` API.

*Does it qualify for zero data retention?*
Token counting is ZDR eligible. Covered Models are subject to restrictions.

*What is the smallest useful call in Python?*
Create an `anthropic.Anthropic()` client and call `messages.count_tokens` with a model and messages, here with a system prompt too:

```python
import anthropic

client = anthropic.Anthropic()

response = client.messages.count_tokens(
    model="claude-opus-5-6",
    system="You are a scientist",
    messages=[{"role": "user", "content": "Hello, Claude"}],
)

print(response.json())
```

With `claude-opus-5-6` the output is `{ "input_tokens": 14 }`.

*How do I include a picture in that call?*
Encode the image bytes with `base64.standard_b64encode(...).decode("utf-8")`, store the string in a variable such as `image_data`, and make the user message's `content` a list that includes this block:

```python
{
    "type": "image",
    "source": {"type": "base64", "media_type": "image/jpeg", "data": image_data},
}
```

The `media_type` shown, `image/jpeg`, is the one for a JPEG file.